**Q: I've reviewed a lot of protocols and want to know how the clinical-trial-protocol skill backs up its sample size. Is the figure presented as final?**

The figure is presented as preliminary. The clinical-trial-protocol skill in Anthropic's anthropics/healthcare repository has the protocol justify its assumptions by citing similar trials by NCT number and name the software used, with nQuery, PASS, R and SAS PROC POWER given as examples. It also includes this disclaimer: "Sample size calculations are preliminary and subject to biostatistician review and validation prior to study initiation. Final sample size may be adjusted based on updated assumptions or regulatory feedback."